**Is there anything that lets me look for a freelancer while I'm chatting with Claude?**

Yes. Fiverr's MCP is listed in the Claude marketplace on claude.com under the tagline "Find and hire freelancers", and its listing has an "Add to Claude" button. According to Fiverr's description, the MCP helps you find and hire freelancers for any project directly from the conversation. One limit applies: the money side is handled elsewhere, because all payments and project checkout take place on fiverr.com and never inside the MCP itself.